A comment-moderation queue for a cycling forum uses Claude Haiku 4.5 in two places: an SDK-based worker and a shell script that sends cURL requests. Both are moving from Claude Models on Google Cloud (Anthropic managed) to Claude Models on Google Cloud (Google managed), and they need different amounts of work.

Start with the model ID. For a model earlier than Claude 4.6, the hyphen before the snapshot date becomes `@`:

```text
Before: claude-haiku-4-5-20251001
After:  claude-haiku-4-5@20251001
```

Once the worker's client is replaced, its Messages API calls stay as they are, except for such IDs and any features that the Google managed offering doesn't support. The shell script takes more editing, because a cURL request needs a new URL, new headers, and a new body.